**The missing package**

A teaching assistant named Wen is setting up a lab in which students build a question-answering tool over lecture notes with Claude on Vertex AI. The lesson on turning passages into numbers stops at its first line, because the library it imports isn't installed on the lab machines.

The library needed is the Google GenAI SDK. Claude can't generate embeddings (lists of numbers that represent a text's meaning), so the Claude Academy course on Vertex AI calls the embedding model `text-embedding-005` through this SDK. Wen installs it from the shell:

```bash
pip install google-genai
```

The students then import it in Python:

```python
from google import genai
```

The two names are written differently. The package to install is `google-genai` with a hyphen, while the import takes `genai` from `google`. After that, the students create a `genai.Client` and call `client.models.embed_content`.